**Q: I'm new to operating Claude Code self-hosted runners. How do I check whether my `--proxy-authorization-command` works? The log hides its error output.**

Run the command yourself on the runner host, and confirm that it prints the whole header value on stdout. The runner uses that value for an authenticating egress proxy, and since it redacts the command's stderr in its log and never logs the header value, a manual run is how you see what the command produces.

A different symptom has a different cause. If the runner exits at startup with `could not start the proxy-authorization listener`, it was unable to open its loopback listener.

Runners belong to Claude Code self-hosted environments, which run cloud sessions in your network and are in public beta on Team and Enterprise plans.